# Decision Guide: Which Language Call to Use in Zoom Video SDK for Web Transcription

Several live transcription calls in the Zoom Video SDK for Web concern language. This guide matches each goal to a call, following the transcription guide in the Zoom plugin for Claude (anthropics/knowledge-work-plugins). The methods belong to the transcription client from `client.getLiveTranscriptionClient()`, and language values come from this import:

```javascript
import { LiveTranscriptionLanguage } from '@zoom/videosdk';
```

**If a user needs to state the language they are speaking,** call `setSpeakingLanguage`.

```javascript
await transcriptionClient.setSpeakingLanguage(
  LiveTranscriptionLanguage.English
);
```

**If transcriptions should be translated into another language,** call `setTranslationLanguage` with the target language.

```javascript
await transcriptionClient.setTranslationLanguage(
  LiveTranscriptionLanguage.Spanish
);
```

**If translation should stop,** call the same method and pass nothing.

```javascript
await transcriptionClient.setTranslationLanguage(); // No argument
```

**If the host wants to fix the transcription language,** the host awaits `transcriptionClient.lockTranscriptionLanguage(true)`, and passing `false` releases the lock. Turning captions off for everyone is a separate host control: `disableCaptions(true)` disables them and `disableCaptions(false)` enables them.

**If the app needs to know which languages are in use now,** call `getCurrentTranscriptionLanguage()` for transcription and `getCurrentTranslationLanguage()` for translation. When the question is about the most recent text instead of the language, the matching pair is `getLatestTranscription()` and `getLatestTranslation()`.

**If the app should react when caption status changes,** subscribe with `client.on('caption-status', ...)`. Three fields in that payload concern language and are easy to confuse. `language` is the name of the caption language, `lang` is the language code, and `sessionLanguage` is the transcription language of the session. The payload also includes `translationStarted`, which shows whether translation is active, and `autoCaption`, which shows whether auto-captioning is enabled.